**Q: When a support drops away later in a science worksheet, shouldn't there be a little note, something like "no template this time," so students aren't surprised?**

Anthropic's `k12-lesson-differentiation` skill says there should not be. Rule R6 of its science reference instructs Claude not to announce scaffold removals to students. If a structured observation sheet is used in Task 1 but not in Task 3, its absence is silent, with no label, aside or comment. The reference gives "(No template this time)" and "Try it without the frame" as examples of wording to leave out. The scaffold simply does not appear, and students encounter the task on its own terms.